# Reading the `/cim` command file in anthropics/financial-services

Anthropic's GitHub repository anthropics/financial-services defines the Investment Banking plugin's `/cim` command in the file `plugins/vertical-plugins/investment-banking/commands/cim.md`. CIM stands for Confidential Information Memorandum, the document that the command drafts. The whole file reads:

```markdown
---
description: Draft a Confidential Information Memorandum
argument-hint: "[company name]"
---

Load the `cim-builder` skill and structure a CIM for the specified company.

If a company name is provided, use it. Otherwise ask the user for the target company and available source materials.
```

Two fields sit between the `---` lines at the top. The `description` field states the command's purpose, and `argument-hint` shows that the expected argument is a company name, so the command is invoked as `/cim [company name]`.

The first instruction below those fields points Claude to a skill. It names `cim-builder` as the skill to load and sets the job: structuring a CIM for whichever company has been specified. The file itself lists no headings or contents for the memorandum.

The second instruction settles how Claude identifies that company, and it has two branches:

| What the user supplies | What the command tells Claude to do |
|---|---|
| A company name | Use the name that was given |
| No company name | Ask for the target company and the available source materials |

The request for source materials is written into the second branch, alongside the question about the target company.